**Q: I started setting a `Content-Encoding` header on my requests to the Claude Messages API and now get 400s. How can I tell whether the header is wrong or the body is?**

The error code separates the two cases. `POST /v1/messages` returns HTTP 400 for both, and `error.details.error_code` holds one of these values:

- `request_body_encoding_unsupported` means the request's `Content-Encoding` is not supported. The declared encoding is the problem.
- `request_body_encoding_invalid` means the request body is not valid for its `Content-Encoding`. The bytes sent don't fit the encoding declared.

With the first code, look at the header value your client sets. With the second, look at how the body is encoded before it is sent.